`anthropic_beta_skill` is a data source in the Anthropic Terraform provider, which manages an Anthropic organization and its Claude Managed Agents resources as code. The data source reads a Skill. It takes three arguments, all optional: `betas`, `find_one_by` and `skill_id`. The provider is in public beta, so breaking changes may require updates to a configuration. Its only official source address is `anthropics/anthropic`.

```terraform
terraform {
  required_providers {
    anthropic = {
      source = "anthropics/anthropic"
    }
  }
}

variable "skill_id" {
  type = string
}

data "anthropic_beta_skill" "example" {
  skill_id = var.skill_id
}
```